**I spotted Claude Haiku 4.5 among the models for threshold compaction somewhere, so I can use it on Foundry or Google-managed Google Cloud too, correct?**

No. Where Claude Haiku 4.5 appears for threshold compaction (automatic summarizing of older context at a token threshold), it is under Managed Agents, on the Claude API, Claude Platform on AWS and Claude Models on Google Cloud (Anthropic managed). It is not listed on Claude Models on Google Cloud (Google managed), Microsoft Foundry (hosted on Anthropic) or Microsoft Foundry (hosted on Azure). On those three platforms the one Haiku model listed is Claude Haiku 5.5, through the Messages API, in beta.